The Greenhouse plugin, listed in the Claude marketplace on claude.com, runs recruiter workflows on a user's own Greenhouse data. Its listing names a daily brief, the week's interviews and candidate status, along with debriefs whose notes and stage moves are confirm-first, meaning the user agrees before anything is recorded. Pipeline and source reviews, draft scorecards written from the user's own notes, and an access check complete the set. Most of these workflows are shown as a page.